After each trade show, a packaging company's PHP back office receives hundreds of booth notes such as "John Smith, john@example.com, likes Enterprise, wants a demo". The developer needs four clean fields per note for the CRM import.

JSON outputs, part of structured outputs on the Claude API, make Claude's reply follow a schema. In the PHP SDK a class describes that schema, and its name goes in `outputConfig`:

```php
use Anthropic\Lib\Concerns\StructuredOutputModelTrait;
use Anthropic\Lib\Contracts\StructuredOutputModel;

$client = new Client();

class ContactInfo implements StructuredOutputModel
{
    use StructuredOutputModelTrait;

    public string $name;
    public string $email;
    public string $plan_interest;
    public bool $demo_requested;
}

$message = $client->messages->create(
    maxTokens: 1024,
    messages: [['role' => 'user', 'content' => $boothNote]],
    model: 'claude-opus-5-6',
    outputConfig: ['format' => ContactInfo::class],
);

$contact = $message->parsedOutput();
```

On success, `$contact` is a typed `ContactInfo` instance. A failed parse leaves it as `null` or an error array, so the import step should confirm `$contact instanceof ContactInfo` before writing a row.